**Vault: definition in Claude Managed Agents (Ruby SDK)**

A vault, in the beta Claude Managed Agents API, is the object that holds credentials for MCP servers. A Slack OAuth token and the GitHub MCP credential are typical contents. The agent definition lists each server in `mcp_servers` with a type, name and URL, and carries no auth. Credentials reach the agent at the session level, through the `vault_ids` array given to `client.beta.sessions.create` in the Ruby SDK.

```ruby
session = client.beta.sessions.create(
  agent: {type: "agent", id: agent.id, version: agent.version},
  environment_id: environment.id,
  async_tools: {type: "enabled"},
  vault_ids: [vault.id]
)
```